The effort level should be set explicitly in Messages API requests when you migrate to Claude Opus 5.6 from Claude Opus 5, 4.8, 4.7, 4.6, 4.5, Claude Sonnet 5.5, or Claude Sonnet 5. Fast mode has a separate step with its own list of models. From Claude Opus 5.5, Claude Opus 5, or Claude Opus 4.6, check any requests that ask for fast mode.